**`ANTHROPIC_API_KEY` or `CLAUDE_CODE_OAUTH_TOKEN`**

`ANTHROPIC_API_KEY` and `CLAUDE_CODE_OAUTH_TOKEN` are the two repository secrets that the Claude Code Action setup guide offers for authentication, with the instruction to choose one. `ANTHROPIC_API_KEY` holds an Anthropic API key, which starts with `sk-ant-`. `CLAUDE_CODE_OAUTH_TOKEN` holds a Claude Code OAuth token. Pro and Max users can generate that token by running this command locally:

```
claude setup-token
```